**Q: I like to check what a plugin exposes before I add it to Claude. Which tools come with the Rocket Lawyer one?**

The Rocket Lawyer plugin, which gives Claude users access to Rocket Lawyer's network of attorneys for contract reviews and legal questions, has ten tools on its Claude marketplace listing:

- `ask_an_attorney`
- `check_entitlement`
- `create_consult`
- `get_all_questions`
- `get_attorney_availability`
- `get_practice_areas`
- `get_question_status`
- `get_rocketlawyer_legal_options`
- `prepare_document_upload`
- `submit_consult`

Five of the ten names begin with `get_`, and two end in `_consult`. Using the plugin requires a Rocket Lawyer account, which is free to start.